A platform engineer at a logistics company writes one launch template for a dozen machines that run her team's Claude Code sessions. To keep folders easy to tell apart, she plans to put each machine's hostname in the working path.

That plan breaks session recovery in Claude Code self-hosted environments (public beta on Team and Enterprise plans), where processes called runners, deployed inside your network, execute cloud sessions. A session requeued from a dead runner gets its checkout path from the new runner's `--base-dir` and `--capacity`, so both values should be identical on every runner in the environment. Per-host values such as a hostname or instance ID should not be used.

She should also pass both flags explicitly, so that neither depends on a default:

```
--base-dir /workspace --capacity 1
```

The same two arguments go on all twelve machines.